Strip-and-retry is the fallback for Claude's thinking block-binding controls (`thinking.block_binding` plus `input_transformations`) wherever the beta header `thinking-binding-controls-2026-08-01` is rejected. The controls relate to history-editing enforcement for thinking blocks, which follows its own rule. On Claude Opus 5.6, Claude Sonnet 5.6, Claude Fable 5.2 and Claude Mythos 5.2, that enforcement applies to every account.